"Make some slides from this spreadsheet" was all Jorge wrote, and he worried about padding. As finance lead at a hotel group, he also knows that leadership asks first which swings were one-time.

A stronger Claude Cowork prompt names each part of the output:

```
Build the three exec slides from the March variance workbook: a headline page with result vs plan, a drivers page with top movers above our materiality threshold and the known one-timers called out, and an outlook page with what carries into Q2. Match last quarter's deck layout and write the .pptx to the close folder.
```

Headline, drivers and outlook is the structure a CFO expects, and spelling it out avoids a fourth slide of filler. Calling out one-timers, the non-recurring items, on the drivers page answers leadership's first question in advance.